**Finance wants Claude API rates for our forecast. Can I quote the figures I remember from last year?**

Look them up again. The Claude Platform Pricing page carries the current numbers, stated per million tokens, for both input and output:

```bash
curl https://platform.claude.com/docs/en/about-claude/pricing.md
```

The `.md` ending makes the URL return Markdown, so the command above prints readable text, and a web fetch tool works as well. For your forecast, take both the input and the output figure. If you're still choosing a model, the Models Overview page at `https://platform.claude.com/docs/en/about-claude/models/overview.md` shows pricing along with model IDs, context windows and comparative latency.